**A thousand agents from one workflow script is more than we want. Can I lower that on self-hosted Claude Managed Agents?**

Yes. The setting is `workflows.max_agents_per_run`, the number of agents that each new workflow run can start. A workflow run is the background execution of an agent-written script under dynamic workflows (beta), and by default one run can start 1,000 agents. Lower the value in the server's settings file and apply the change.

This setting makes runs smaller. How many agents work at once is governed by different settings, `workflows.max_live_threads_per_run` and `workflows.max_live_threads`, which you lower to reduce overrun past a session budget.